**Why older organization-wide skill shares vanish and return**

In a Claude Team or Enterprise organization, a skill may be visible only to its author even though it was once shared with all members. That happens while the Publishing setting is off. The skill reappears for everyone, with no review step, once Publishing moves to "Open" or "Requires review", unless it failed a security scan, in which case the block remains. The skills affected are those shared under the older "Share with organization" setting.